**Upload limits: which ones Anthropic can raise**

The upload limits of the Plugins API for Claude Enterprise include four on size and count:

| Limited item | Value |
| --- | --- |
| Request body | 200 MB |
| All uncompressed files together | 200 MB |
| Files in one upload | 5,000 |
| Plugins in one marketplace | 1,000 |

Anthropic can raise the last two. The marketplace figure includes plugins that the API does not list. All four limits apply to creating a plugin and to creating a version.